Claude Haiku 4.5 (`claude-haiku-4-5`) to Claude Sonnet 5.6 is a migration whose biggest change is that thinking is always on, even in Messages API requests that don't ask for it. Claude Sonnet 5.6 returns errors for thinking budgets, sampling parameters (`temperature`, `top_p`, and `top_k`), prefill (a prefilled assistant turn at the end of `messages`), and forced tool use. The price per token is higher, and the same text produces about 30 percent more tokens.